The `tunnel-client` and `mcp-proxy` logs are where you find the point at which a Claude Enterprise MCP tunnel request failed. Read the last 15 minutes of both. On Helm, with the default name `mcp-tunnel`:

```bash
kubectl -n mcp-tunnel logs -l app.kubernetes.io/component=gateway -c tunnel-client --prefix --tail=-1 --since=15m
kubectl -n mcp-tunnel logs -l app.kubernetes.io/component=gateway -c mcp-proxy --prefix --tail=-1 --since=15m
```

On Docker Compose, from the deployment directory:

```bash
docker compose logs --since 15m tunnel-client
docker compose logs --since 15m mcp-proxy
```